**Q: My Claude Code cloud session says `3 of 13 tools available` for an MCP server. The other ten are just still loading, right?**

That count means Claude can't use the other 10 tools from that Model Context Protocol (MCP) server. In a Claude Code cloud session, check these three causes:

- A deny rule in your repository's `.claude/settings.json` names the tool or its entire server.
- The tool's full name runs longer than 128 characters.
- The server lists the tool for its own interface and not for Claude.

These are not the only possible causes, so a tool can be missing for another reason even after you rule out all three.